The `health` tool is the first step in the preferred flow of the `testdino-releases` skill, part of the TestDino plugin. The skill tells Claude to call it when the `projectId`, the identifier of the TestDino project, is not known. The step is conditional, so it applies only when that identifier is missing. TestDino's README uses the same tool to verify access with this prompt:

```text
Use the TestDino connector. Call health and tell me which projects I have access to.
```

According to the README, the reply should include the user's identity, connector scope and usable `projectId` values.